The Padlet connector for Claude covers both the building of boards and the handling of posts on them. According to its Claude marketplace listing, users can create padlets, which are Padlet's collaborative boards, and organize them with sections, layouts, wallpapers, and appearance settings. They can add, edit, arrange, pin, and sort posts. On Freeform boards, users can also draw connections between posts.